**New to this. How do I get Claude's API to start remembering a conversation for me?**

Create a message thread, a beta Messages API feature that briefly stores a conversation on the server. Build your first request the way you normally would, with the full conversation, `system` and any `tools`. Then add `"thread": {"type": "create"}` and the beta header. In the Python SDK:

```python
client = anthropic.Anthropic()

first = client.beta.messages.create(
    model="claude-opus-5-6",
    max_tokens=1024,
    system="You are a travel assistant.",
    messages=[{"role": "user", "content": "Help me plan a trip to Lisbon."}],
    thread={"type": "create"},
    betas=["message-threads-2026-08-12"],
)
```

The API stores the conversation, Claude's reply included, under the response `id`. Hold on to `first.id`, because the next turn refers to it.